**Assignable-user and picker endpoints in Jira Cloud**

`GET /rest/api/3/user/assignable/search` returns the users who can be assigned, and it takes `query` together with either `project` or `issueKey`. The `jira-api` skill of the Jira plugin in Anthropic's anthropics/claude-tag-plugins repository lists three related Jira Cloud REST API endpoints beside it:

```
GET /rest/api/3/user/assignable/multiProjectSearch   # params: query, projectKeys
GET /rest/api/3/user/picker                          # param: query
GET /rest/api/3/groupuserpicker                      # param: query
```

The `user/picker` endpoint is the typeahead for @-mentions, and `groupuserpicker` returns users and groups.